If a workflow still passes `anthropic_api_key`, the key wins over federation, so that input has to be removed. In its place go the organization, federation rule, service account and workspace IDs, saved as repository variables, together with `id-token: write` under `permissions`.

```yaml
        with:
          anthropic_organization_id: ${{ vars.ANTHROPIC_ORGANIZATION_ID }}
          anthropic_federation_rule_id: ${{ vars.ANTHROPIC_FEDERATION_RULE_ID }}
          anthropic_service_account_id: ${{ vars.ANTHROPIC_SERVICE_ACCOUNT_ID }}
          anthropic_workspace_id: ${{ vars.ANTHROPIC_WORKSPACE_ID }}
```

This is how `anthropics/claude-plugins-official/plugins/claude-security`, the Claude Security Plugin's GitHub Action, is switched to workload identity federation.